Contractors ask a plumbing-supply quote bot about fittings all day, and the same long instructions go out with each message. Its developer wants Claude to stop reprocessing them, yet hasn't settled on a model and doesn't want to be locked in.

Prompt caching is supported on all active Claude models, so the choice stays open. On the Messages API it can be switched on in two ways. Automatic caching is the easiest: one field at the top level of the request body, shown here in the Python SDK.

```python
client = anthropic.Anthropic()

response = client.messages.create(
    model="claude-opus-5-6",
    max_tokens=1024,
    cache_control={"type": "ephemeral"},
    system="You quote plumbing parts. [long instructions]",
    messages=[{"role": "user", "content": "Quote 20 brass elbows."}],
)
```

The alternative is explicit caching, where at least one `cache_control` breakpoint goes directly on an individual content block. That route gives fine-grained control over exactly which part of the prompt gets cached.